A weather record mixes text, a decimal reading, a whole-number count, and a yes-or-no flag, and a Claude structured outputs schema can type all of them:

```json
{
  "type": "object",
  "properties": {
    "station": { "type": "string" },
    "temperature": { "type": "number" },
    "samples": { "type": "integer" },
    "calibrated": { "type": "boolean", "default": false }
  },
  "required": ["station", "temperature", "samples"],
  "additionalProperties": false
}
```

Array and null complete the seven basic types available to JSON outputs and strict tools. The value `false` attached to `calibrated` uses the `default` property, which any supported type may carry. Some rules and limits differ for Claude 5.5 and earlier models.